**Bringing many standalone Claude Design projects to Claude together**

To transfer multiple projects from standalone Claude Design in one go, visit Claude's Artifacts page on the web, checking that the correct organization is active if you belong to several. Look for "Move" in the banner titled "Claude Design lives here now," or "Move your projects" over your list. When both are missing, click "…" on the Design tile (or "…" at the top right if the tile is absent) to reach the Claude Design menu, then pick "Move from standalone…" or "Move." Most users get a list of projects, templates, and design systems they own.